**No usage attributes on `anthropic.messages.tool_runner`**

The `anthropic.messages.tool_runner` OpenTelemetry span, emitted by the Anthropic SDK for the Messages tool runner's loop, does not have usage attributes. Token usage for the loop is recorded on its children instead. The loop produces one `anthropic.messages.create` child span for each request that it sends, and those are the spans to read when you need usage figures.